**I'm guessing Zapier was already deep into AI before it tried Claude Cowork. Is that fair?**

Yes, going by the figures in Anthropic's customer story on Zapier and Claude Cowork. It reports that 97% of Zapier employees use AI in their daily work and that thousands of AI agents are deployed across the company. The story also notes that Zapier was one of Anthropic's earliest MCP partners. For a sense of scale, it describes Zapier as connecting nearly 8,000 apps for more than 3.4 million businesses, and it lists the company as a large software firm located in North America.